# Code review: an "always allow" handler

This callback for the Python Agent SDK (`claude-agent-sdk`) runs after a person clicks "always allow". It hands every suggestion back to Claude Code.

```python
async def always_allow(tool_name, input_data, context):
    return PermissionResultAllow(
        behavior="allow",
        updated_permissions=context.suggestions,
    )
```

**Redundant argument.** `behavior` must be `"allow"` on `PermissionResultAllow`, and that is already its default. The other two fields default to `None`: `updated_input`, a dict used in place of the tool's original input, and `updated_permissions`, the list of `PermissionUpdate` objects to apply.

**Tell the person what gets saved.** `context.suggestions` is a `list[PermissionUpdate]` that comes from the CLI. For Bash prompts it can contain a suggestion whose destination is `localSettings`. Returning that one writes the rule to `.claude/settings.local.json`, so it outlives the current session.

**Missing branch for auto mode.** From Python Agent SDK 0.2.194, `context.auto_mode_unchecked` is `True` when Claude Code asks your app in place of auto mode's safety check. An allow result then covers that single call, and Claude Code discards whatever you put in `updated_permissions`. "Always allow" would be a false promise there. Show the `decision_reason` text, state that auto mode didn't check the call, and offer a one-time approval.

**Watch the size if this list grows.** Should later code merge more updates in, keep the total at 4,096 items or fewer. Every `PermissionUpdate` is one item, and each entry in its `rules` or `directories` list is another. Above the limit, Claude Code rejects the result as invalid and denies the tool call.